One query for each kind of change, rather than one for each account, is how changes across a seller's watched accounts are meant to be gathered in Common Room. Every commonroom_list_objects call covers the entire list for the time window, using `groupSegmentId`, `memberSegmentId`, or domains through `companyWebsite`. Field names come from commonroom_get_catalog and are not to be guessed. The only per-account queries allowed are the detail lookups for the top accounts. Claude receives these instructions in Step 1 of the Common Room plugin's `watchlist` skill.